**We're moving to Claude Platform on AWS and use both plain Messages API calls and Managed Agents. Do I need two compatibility lists for effort?**

One list is enough. Claude Platform on AWS offers the effort parameter (the trade-off between thoroughness and token efficiency) in both APIs for an identical set of 15 models: Claude Fable 5.2, Claude Fable 5.1, Claude Fable 5, Claude Opus 5.6, Claude Opus 5.5, Claude Opus 5, Claude Opus 4.8, Claude Opus 4.7, Claude Opus 4.6, Claude Opus 4.5, Claude Sonnet 5.6, Claude Sonnet 5.5, Claude Sonnet 5, Claude Sonnet 4.6 and Claude Haiku 5.5. Watch for one gap during the move: no Claude Mythos model is on that list. The field differs by API: `output_config.effort` on a Messages request, versus `effort` on an agent's model object or a session's model override.